A site reliability engineer sees database queries in her team's request traces but a blank gap wherever the Rust service waits on Claude, so developers have been wrapping each call in timing code. Anthropic's Rust SDK, the `anthropic` crate (public beta), covers this with the `opentelemetry-0_33` Cargo feature, which creates an OpenTelemetry span for each API call.

The same service contains a helper that converts the SDK's date values into the types of the `time` crate. The `time-0_3` feature adds conversions between the SDK's `Timestamp` or `Date` and that crate's types, and `jiff-0_2` does the same for the `jiff` crate. None of the three features is a default, so she names the two that she needs:

```sh
cargo add anthropic --features opentelemetry-0_33,time-0_3
```